Kenta Yamamoto is Chief Innovation Officer and Co-Founder at primeNumber. He comes from an engineering background, but his role as a business lead leaves him no time to write code himself. He is the listed speaker for the Code with Claude session "Code less, query more with sub-agents and data", which draws on his use of Claude Code sub-agents.